While building a review queue for integration requests, a contractor for a university department notices that each request contains a nested description of the integration being asked for. He starts searching for an endpoint that would fetch that nested item separately.

The nested item is a `BetaDirectoryConnector` object of the beta Connectors API on the Claude Platform. It represents a connector's listing in the connector directory, and it is not a resource of this API. It appears embedded for identification, in three roles: to identify a Connector Request, to identify a Connector Request Block, or to identify the listing that a Connector was added from.

The contractor should therefore read the listing where it is embedded. An organization's own Connector is a different thing, retrieved by ID with `GET /v1/organizations/connectors/{connector_id}`.